A festival organizer has signed up a dozen freelance stagehands for the summer season. They need to be entered in the system the festival pays through, attached to the season's work that is already set up there, and sent their invitations.

The Wingspan plugin for Claude covers those three steps with its `onboarding-contractors` component, which adds contractors to Wingspan, assigns them to an existing engagement and sends their invites. The assignment is to an engagement that already exists, which matches the organizer's case. The component is meant for requests such as "add these contractors", "onboard these people" and "invite [name] to Wingspan". The organizer can give Claude the stagehands' details with "onboard these people", and the plugin shows a preview before anything is written.